A sales rep, Noor, asked Claude in Slack to stop answering untagged messages in the deals channel. Her admin wonders whether he must repeat the change somewhere official.

He doesn't. Claude Tag's automatic replies for a channel come from one setting, **How Claude participates**, and three places edit it, so a change in one shows up in the others:

1. **In Slack:** ask Claude in the channel, as Noor did. Claude confirms the change.
2. **The channel's Configure page:** open the **Configure** link in the footer of any Claude reply in the channel, switch the **Respond automatically** toggle, and click **Save**.
3. **Claude Tag admin settings**, for Owners and Claude Tag admins: go to **Organization settings > Claude Tag**, select the channel on the **Channels** tab, and switch **Respond automatically** on its **General** tab.

When **Channel member edits** is set to **Block**, Claude declines requests made in Slack.